**After creating a memory, how do I refer to it again?**

*Total beginner with Claude Managed Agents. I saved a formatting preference into a memory store from Python and later want it somewhere else. Do I have to list the store to find it?*

No listing is needed if you keep the return value. `memories.create` gives back the new memory, and its `id` is what `memories.update` takes:

```python
mem = client.beta.memory_stores.memories.create(
    store.id,
    path="/preferences/formatting.md",
    content="Always use tabs, not spaces.",
)

client.beta.memory_stores.memories.update(
    mem.id,
    memory_store_id=store.id,
    path="/archive/2026_q1_formatting.md",
)
```

The second call passes only a `path`, so it moves the memory. Either call returns `409 memory_path_conflict_error` if its target path is occupied. Memory stores are in public beta. Never put credentials, API keys or tokens in them, because memories are replayed into later sessions that mount the store.